Meshy is a plugin listed in the Claude marketplace at claude.com/marketplace/plugins/meshy, where it carries the label "Anthropic verified". It works with the Meshy AI API. According to its listing, the plugin generates 3D models, textures and images, rigs and animates characters, and prepares models for 3D printing.